**How to leave a Claude Code task running and view the result as a web page**

A long task in Claude Code does not have to tie you to a terminal. These steps combine background sessions, agent view and artifacts.

**1. Put the work in the background.** A background session is a session that keeps running with no terminal attached, so you can leave and come back. To start a new one from your shell:

```bash
claude --bg
```

If you are already in a session, send that session to the background with this command:

```text
/background
```

**2. Check which sessions are waiting for you.** Open agent view:

```bash
claude agents
```

Agent view is a screen that shows which background sessions need your input, and you can also start background sessions from it. It is in research preview.

**3. Look at the output visually.** When terminal text is awkward to read, an artifact is an alternative. An artifact is a live, interactive web page that Claude Code publishes from your session to a private URL on claude.ai. When the session republishes, the page updates in place.

**4. Find or share the page later.** Artifacts made from Claude Code show up in the same gallery as the ones created in claude.ai conversations, so there is one place to look for both. You can share an artifact, but the sharing options you get depend on your plan.